A developer on a freight-rate lookup tool has typed her hook's parameters as `any` because she couldn't find the right imports. Anthropic's TypeScript SDK exports them for its beta browser toolset, from two paths:

```typescript
import type { BetaToolsetCallContext } from "@anthropic-ai/sdk/helpers/beta/toolsets";
import type {
  BetaBrowserMemberInput,
  BetaBrowserMemberName
} from "@anthropic-ai/sdk/resources/beta";

class RateBrowser extends MyBrowser {
  protected override async execute(
    ctx: BetaToolsetCallContext,
    name: BetaBrowserMemberName,
    input: BetaBrowserMemberInput
  ) {
    const result = await super.execute(ctx, name, input);
    log.info(`${ctx.toolUse?.id ?? "-"} ${name}`);
    return result;
  }
}
```

The context type lives under `helpers/beta/toolsets`, while the member name and input types live under `resources/beta`. A member is one browser action, and `ctx.toolUse?.id` holds the call's ID. `MyBrowser` and `log` are her own code. This override makes the SDK count every member as implemented, so she disables those her driver can't serve through `configs`.